**When a task needs a browser window but not a full desktop**

A developer whose application already hosts a browser may want Claude to operate in that viewport alone. The Claude API added a client toolset for this on August 19, 2026, for Claude Opus 5, Claude Sonnet 5, Claude Fable 5, Claude Mythos 5, and Claude Opus 4.8. The application supplied the browser, and the toolset worked inside it rather than across an entire desktop. Its name was the browser use tool, `browser_toolset_20260801`.